**To bill a customer's Claude organization through Claude Platform OAuth, I assume I pass their organization ID in the PAR call. What's the parameter called?**

The customer is identified differently. In Claude Platform OAuth (beta), the pushed authorization request (PAR) takes `user_profile_id`: the ID of a user profile in *your* organization that represents the customer. The profile must not be archived.

Pair it with one of two `scope` values:

```
scope=billing:attribution
scope=billing:attribution offline_access
```

`billing:attribution` requests a connection that lets you bill the customer's Claude organization for the Claude API requests the customer directs you to make. Adding `offline_access` also gives your app a refresh token. On a billing connection, `offline_access` is sent only together with `billing:attribution`.